**Your organization has access, but you're signed in elsewhere**

Belonging to several Claude Console organizations means that the active one matters. When one of them already has access to self-hosted Claude Managed Agents, you get that access by signing in to the Claude Console and switching over to it. If none of your organizations has access yet, contact your Anthropic account team, which handles requests for self-hosted Claude Managed Agents.